An integrations developer maintains several MCP connectors that staff use through Claude in Word. One keeps failing, but every trace he opens labels the tool `mcp_tool`.

Spans from Claude for M365 normalize connector tool names to that literal. The add-in's diagnostic log records, sent to a custom OpenTelemetry collector on warnings and errors, are more specific: their `tool_name` attribute shows a connector tool as `mcp__<server>__<tool>`, so he can identify it there.

One setup changes this. If an administrator-managed settings document delivers the collector and does not select tool inputs, the `toolDetails` category, the records arrive in reduced form. The add-in swaps the server and tool parts for hashes and adds `body.length`, which holds the length of the message. A given tool always gets the same value, so he could still group failures by tool without seeing its name.